A life-sciences project can be anchored in four typical ways. A researcher can commit to an organism, tissue or cell type and leave question and method open; commit to a biological question and leave system and method open; commit to a method and leave system and question open; or commit to a practical goal and leave system and method open. Anthropic's bio-research plugin calls these fixing the system, the question, the tool and the application, in its Parameter Fixation Strategy reference.